**`attested_at` against older and newer stored activities**

`attested_at` dates an attestation present in a Compliance API Security posture response, and the daily comparison weighs it against your stored activities for that control. With none stored, or all of them older, the verdict is Look into and the placeholder rules apply. With a newest `attested`, `changed`, `renewed`, or `cleared` activity that is newer, look for another activity from almost the same time. Finding one makes it Expected, as such changes can be stored in either order. Without one, it is Look into: contact Anthropic support once.